The LogRocket plugin listing for Claude Code gives two pieces of advice on phrasing requests. For open-ended investigation, it recommends natural language and says the plugin will route the request to the right tool. For targeted debugging, it recommends being specific about URLs, user identifiers, time ranges and custom events, which yields more precise results.